A range migration on a Claude organization's IP allowlist, done through the Admin API (beta), keeps the old and new ranges listed together until the move is finished. It has four steps:

1. Add the new range without dropping the old one.
2. Wait about 15 minutes, then confirm that the apps and traffic being moved work from the new range.
3. Move the traffic.
4. Remove the old range, sending that request from an address that stays listed.

Don't use the allowlist endpoints as the test in step 2, because they follow a change within seconds.